Lucía is planning a weekend sale for a cosmetics brand and wants emails and text messages from Klaviyo to work as one sequence. A colleague suggests copying the email recipient list and sending limits straight over to the texts. She is unsure that the two can be handled as the same thing.

The `klaviyo-email-and-sms-coordination` skill, part of the Klaviyo Skills – Automations.app plugin for Claude, keeps them apart. According to the plugin's listing, it plans coordinated Klaviyo email and SMS touches "without treating channel permissions or frequency controls as interchangeable." A touch is one message to a customer, channel permissions concern who may be contacted by each route, and frequency controls limit how often. The skill therefore plans the combined sequence Lucía wants without assuming that email's permissions or limits carry over to SMS.

She gets it by selecting "Add to Claude" on the plugin's Claude marketplace listing.